**Header plus field: `resumption-2026-10-08` and `params.resumption`**

`resumption-2026-10-08` is a beta header sent at the moment each Claude Message Batch is created, and SDK users call the beta batch methods for this step. The `resumption` field works one level down, inside the `params` of a single request. Resumable Messages in a batch needs both. Add the field to every request that might need resuming:

```json
"params": {
  "model": "claude-opus-5-6",
  "max_tokens": 32768,
  "resumption": {"type": "enabled"}
}
```

The fragment omits `messages` for brevity.